A chess-coaching site streams move-by-move commentary from Claude through the Amazon Bedrock Converse API. It builds each payload by hand and decodes the reply stream with its own parser. The developer wants to move to Claude Platform on AWS, which Anthropic operates and AWS Marketplace bills, and hopes the payload builder and parser can come along untouched.

Both need work. Converse and InvokeModel are the APIs of `bedrock-runtime`, while Claude Platform on AWS exposes the Claude API at `/v1/{endpoint}`. The site must rewrite what it sends and what it reads back into the Messages API format.

The stream decoder has to be replaced too. `bedrock-runtime` streams in AWS EventStream format. Claude Platform on AWS streams server-sent events (SSE), the same format as the Claude API. The base URL, SigV4 service name, model IDs and the `anthropic-workspace-id` header are further changes on top of these two rewrites.